**Q: We picked gRPC for the telemetry collector in the Enterprise Admin Console, so I set `OTEL_EXPORTER_OTLP_CERTIFICATE` to our private CA. That should be right for gRPC, but Claude Code seems not to use it. Why?**

That variable belongs to the gRPC set, and Claude Code ignores the whole gRPC set for sessions that export to the Enterprise Admin Console's collector. Besides `OTEL_EXPORTER_OTLP_CERTIFICATE`, this covers `OTEL_EXPORTER_OTLP_CLIENT_KEY` and `OTEL_EXPORTER_OTLP_CLIENT_CERTIFICATE`.

No matter which protocol you selected in the console, these sessions take the HTTP-style mTLS variables: `CLAUDE_CODE_CLIENT_CERT`, `CLAUDE_CODE_CLIENT_KEY`, and, if needed, `CLAUDE_CODE_CLIENT_KEY_PASSPHRASE`. Since your collector uses a private certificate authority, set `NODE_EXTRA_CA_CERTS` so that Claude Code trusts it.